**My monitoring flags non-200 responses, so I figured it would catch any tool search failure. Is that right?**

It would miss some. The Claude API uses a 400 status for problems that stop it from processing the request, such as deferring every tool. When the tool search tool fails while running a search, the status is 200 and the error sits inside the response body:

```json
{
  "type": "tool_search_tool_result",
  "tool_use_id": "srvtoolu_01ABC123",
  "content": {
    "type": "tool_search_tool_result_error",
    "error_code": "invalid_tool_input",
    "error_message": "Invalid regular expression pattern: missing ) at position 1"
  }
}
```

To detect these failures, inspect each `tool_search_tool_result` block and check whether `content.type` is `tool_search_tool_result_error`. Then record `error_code` and `error_message`.